`unrestricted` networking in a Claude Managed Agents (beta) environment places no limit on the agent's `web_search` and `web_fetch` tools. Self-hosted environments (`type: "self_hosted"`) do not limit those tools either. The case that differs is `limited` networking, where `allowed_hosts` also applies to both `web_search` and `web_fetch`. These rules describe the environment alone; the agent toolset can still switch either tool off or restrict its domains, in both environment types.